# Briefing for a budget owner: what the cache lines in Claude API usage mean

You asked how to tell whether our assistant's prompt caching is saving money. Prompt caching stores the repeated opening portion of a prompt so that later requests can reuse it. Every Claude API response includes a `usage` object, and two of its fields describe the cache.

**Writes.** `cache_creation_input_tokens` is the number of tokens stored in the cache by that request. They carry a premium, about 1.25×.

**Reads.** `cache_read_input_tokens` is the number of tokens supplied from the cache. They cost less than ordinary input, but the discount varies from model to model, so a forecast needs the read price of the specific model we run.

**What a reasonable write volume looks like.** A long conversation does not pay the premium on its full length each turn. Writes are billed only for the portion past the furthest point where the cache matched. In a working loop that portion is approximately the assistant's previous answer plus whatever input was just added. As an illustration, if the last answer was 600 tokens and the customer then typed 100, expect a write near 700, even when the conversation holds 80,000 tokens. A write near 80,000 on every request signals a fault that engineering should investigate.

**Why uptime reports will not help.** When caching breaks, the Claude API returns no error and no warning. Customers keep receiving answers, and spending rises. Success rates look normal throughout, which leaves the `usage` fields as the only data that can confirm caching works. Ask for those fields in any cost review.